**Why a subdirectory's instructions can arrive late or cut short in Claude Code**

If instructions stored in a subfolder reach Claude only after it works with files there, or only their opening part arrives, the cause is how Claude Code treats nested CLAUDE.md files. One that sits under the working directory is discovered as Claude works with files in that area, and only its beginning is delivered when it is over the per-file size limit. Claude Code also reads CLAUDE.md files in the working directory itself and in the directories above it.